**Recipe: sorting thinking entries into alerts and noise (Python SDK)**

A monitoring hook for preserved thinking on the Claude API needs one input: the `input_transformations` array. Responses include it next to `usage` when the request sends the beta header `thinking-binding-controls-2026-08-01` to a model that supports thinking, such as `claude-opus-5-6`. Entries carry `type`, `path`, and `reason`, and the array has none when nothing was dropped and nothing invalid got through.

```python
def actionable(response):
    entries = response.input_transformations or []
    return [
        entry
        for entry in entries
        if entry.type in ("thinking_dropped", "thinking_mismatch_allowed")
        and entry.reason == "prefix_binding_mismatch"
    ]
```

Here `response` is the result of `client.beta.messages.create`. The filter lists the values it knows, so an unrecognized `type` or `reason` falls through silently, which is the intended handling.

Both kept combinations say that whatever preceded the thinking block differs from what the block recorded, and both are yours to fix. Their consequences differ:

| `type` | What happened to the block |
|---|---|
| `thinking_dropped` | The API dropped it. |
| `thinking_mismatch_allowed` | Claude read it unchanged, and it's billed. |

The second row occurs only on some models, and only for requests that leave `prefix_mismatch_behavior` unset.

The same function serves as a test assertion: fail when it returns anything. Asserting that the raw array is empty is too strict, because a model switch is expected to bring `model_binding_mismatch` or `organization_binding_mismatch` entries.

Streaming callers must locate the array first. Read it from the `message` of the `message_start` event, and if a mid-stream fallback occurs, replace it with the one carried by the final `message_delta` event.